Before drawing an architecture diagram for his team, a systems architect named Kwame needs one thing settled. Anthropic announced 28 integrations between Claude and security and compliance tools, and he wonders whether each one reaches Claude in its own way or whether they share a foundation.

They share one. According to the Claude changelog, all 28 integrations, some of which were in preview or coming soon when announced, are built on the Claude Compliance API. That API gives programmatic access to two kinds of data:

1. Conversation content from Claude Enterprise: chats, uploaded files and projects.
2. Activity events across Claude Enterprise and the Claude Platform: logins, admin actions and configuration changes.

Kwame draws the Claude Compliance API as a single layer beneath the integrations and labels it with those two kinds of data.